**I'd like to use an SDK worker instead of the CLI one for self-hosted Claude Managed Agents. Can it share a VM with our other services?**

Don't put it there. A worker, the program that takes work from your server and runs the agent's shell and file tools, comes in two forms: the `ant beta:worker` command or an SDK worker. Neither form isolates the agent's `bash` tool.

That tool is a real shell. It has the same permissions and network access as the worker process, so whatever the worker can read or reach on a shared VM, the agent's commands can too. Any worker that you start yourself should run in a disposable container or VM holding nothing you need to protect.